**Q: We set `isLocalDevMcpEnabled` to `false` long ago on our third-party Claude Desktop deployment. Why did plugin MCP servers suddenly stop?**

The setting's reach grew in v3.1623.0 (2026-10-20). In third-party (3P) deployments, `false` began to stop local MCP servers from plugins too, including plugins from your organization's marketplaces. It also began to stop local servers from Claude Code's `managed-mcp.json` that use `${VAR}`, and, in Code, local servers from Claude Code's own configuration files. Remote servers and org-plugins directory servers still run.

Version 3.1623.4 (2026-10-22) narrowed the `managed-mcp.json` case: a local server that uses `${VAR}` only in its `env` values runs, while one with a variable in its command or arguments is still stopped.